To squeeze twelve product names under a bar chart, a finance manager at a furniture retailer shrank the axis text to 7pt. Her director now squints at it, and she asks how small chart text can reasonably go.

Anthropic's Data Analyst plugin includes a data-visualization skill that sets a floor for Claude's charts: a minimum of 10pt for labels and 12pt for titles. These are accessibility minimums, and larger text is allowed. The skill's own matplotlib style setup meets both, as this excerpt shows:

```python
import matplotlib.pyplot as plt

plt.rcParams.update({
    'axes.titlesize': 14,
    'axes.labelsize': 11,
    'xtick.labelsize': 10,
    'ytick.labelsize': 10,
    'legend.fontsize': 10,
})
```

Her 7pt labels fall below the minimum. For crowded axis labels, the skill advises shortening or wrapping them, and it lists a horizontal bar chart as the alternative when a comparison has many categories.